To change tool output and nothing else, Ruby code using the Claude API's tool runner (beta) narrows its target in two stages after `runner.next_message` returns. The message stage tests the last entry of `runner.params[:messages]` for presence, for the user role that tool results travel under, and for array content. The block stage then picks out the tool results within that array.

```ruby
last = runner.params[:messages].last
if last && last[:role] == :user && last[:content].is_a?(Array)
  last[:content].each do |block|
    block[:cache_control] = {type: "ephemeral"} if block[:type] == :tool_result
  end
end
```

Only blocks that pass `block[:type] == :tool_result` receive the prompt caching marker.